`eventId` is the unique key that the Zoom plugin's webhook example (anthropics/knowledge-work-plugins) builds so that a webhook retried by Zoom is not processed twice. It joins the event name, `event_ts` and the payload object's ID, using an empty string when that ID is missing. Processed keys are held in an in-memory `Set` called `processedEvents`. An event whose key is already present is skipped, yet it still gets status 200.

```javascript
const processedEvents = new Set();

const eventId = `${event}-${event_ts}-${payload.object?.id || ''}`;

if (processedEvents.has(eventId)) {
  console.log(`Duplicate event: ${eventId}`);
  return res.status(200).send();  // Still return 200
}
```